**Site-level Dial by Name Directory endpoints in the Zoom Phone API**

`ListUsersFromDirectoryBySite`, `AddUsersToDirectoryBySite` and `DeleteUsersFromDirectoryBySite` are the Zoom Phone API operations for a particular site's Dial by Name Directory. They list, add and delete directory users, and each identifies the site with `{siteId}` in the path. They account for three of the six operations under the Dial by Name Directory tag in the Zoom plugin's Phone reference in Anthropic's knowledge-work-plugins repository.

```
GET    /phone/sites/{siteId}/dial_by_name_directory/extensions
POST   /phone/sites/{siteId}/dial_by_name_directory/extensions
DELETE /phone/sites/{siteId}/dial_by_name_directory/extensions
```